**Naming part of a site in an agent's search domain list**

To refer to one area of a site, a `web_search` domain in Claude Managed Agents, used with the `managed-agents-2026-04-01` beta header, may continue past the hostname. The search provider treats such a value as a URL pattern, not a strict host rule, so prefer a plain hostname like `example.com`. Spaces are forbidden in the added part, as are `?`, `#`, `$`, `,`, `|`, `^` and `!`. `web_fetch` domains accept no path. The form, seen in `example.com/blog`, is called a path suffix.